**Which models can run a flashcard lookup?**

A language-learning app lets Claude fetch a learner's overdue flashcards, and it has been pinned to `claude-opus-4-5-20251101` since launch. The developer wants to trial other models and needs to know which ones accept his function descriptions.

On Claude Platform those descriptions are tool definitions, a stable feature. In the Messages API they go in the `tools` parameter. The supported models are:

- Fable: `claude-fable-5-2`, `claude-fable-5-1`, `claude-fable-5`
- Mythos: `claude-mythos-5-2`, `claude-mythos-5-1`, `claude-mythos-5`, `claude-mythos-preview`
- Opus: `claude-opus-5-6`, `claude-opus-5-5`, `claude-opus-5`, `claude-opus-4-8`, `claude-opus-4-7`, `claude-opus-4-6`, `claude-opus-4-5-20251101`
- Sonnet: `claude-sonnet-5-6`, `claude-sonnet-5-5`, `claude-sonnet-5`, `claude-sonnet-4-6`
- Haiku: `claude-haiku-5-5`, `claude-haiku-4-5-20251001`

His current model is on the list. For a trial, he can set the request's `model` to another listed ID, such as `claude-haiku-5-5` or `claude-opus-5-6`.